# How to plan a migration off Claude Opus 4.5

Claude Opus 4.5 (`claude-opus-4-5-20251101`) has been deprecated since November 23, 2026, which means that it functions but is no longer recommended. These steps move an application off it before retirement, when requests begin to fail.

1. **Locate the usage.** Open the Usage page in Claude Console, click **Export**, and read the CSV. It shows usage by API key and model, which reveals the keys that still call Claude Opus 4.5.

2. **Record the deadline.** For the Claude API, write down January 22, 2027.

3. **Check Microsoft Foundry per Azure subscription.** Foundry has two possible dates for Claude Opus 4.5. An Azure subscription that sent requests to the model before January 22, 2027 keeps it until February 22, 2027. Every other subscription has the January 22, 2027 date. Check the date directly instead of relying on an email, as Anthropic advises for cloud platforms, even ones that it operates.

4. **Select the target.** Anthropic recommends `claude-opus-5-6` or `claude-opus-5-5`. Claude Opus 5.6 comes first, and Claude Opus 5.5 is for an organization that can't meet the data retention requirement of Claude Opus 5.6.

5. **Apply the listed changes.** The Claude Opus 5.6 migration guide lists what to change. A team heading to Claude Opus 5.5 can work from it too, since most of the changes carry over, and can read "What's new in Claude Opus 5.6" for the differences between the two models.

6. **Test and switch.** Run your application against the new model well before your retirement date, then update the model ID in your code.